The CI replay is a regression test for preserved thinking on the Claude API. It takes one multi-turn capture for each traffic class and replays it with `prefix_mismatch_behavior` set to `"error"`. Models with preserved thinking, Claude Fable 5.1 included, require replayed thinking blocks to match the conversation prefix: the `system` prompt, the `tools` and the earlier messages. Under `"error"` a mismatch fails the request, so any newly introduced prefix edit fails the build.